Captions in a webinar-slide indexer point at the wrong spots. The developer had scaled 1920×1080 frames so the long side was 1,568 px and assumed Claude worked at 1568×882. A standard-tier Claude model uses 1456×819, because 1568×882 exceeds the 1,568 visual token budget. The wrong size throws every coordinate noticeably off. Anthropic's Python reference implementation applies both limits; for high-resolution-tier models, pass `max_edge=2576` and `max_tokens=4784`.

```python
import math

def count_image_tokens(width, height):
    return math.ceil(width / 28) * math.ceil(height / 28)

def resized_size(width, height, max_edge=1568, max_tokens=1568):
    def fits(w, h):
        return (
            math.ceil(w / 28) * 28 <= max_edge
            and math.ceil(h / 28) * 28 <= max_edge
            and count_image_tokens(w, h) <= max_tokens
        )

    if fits(width, height):
        return (width, height)
    if height > width:
        resized_h, resized_w = resized_size(height, width, max_edge, max_tokens)
        return (resized_w, resized_h)

    aspect_ratio = width / height
    lo, hi = 1, width
    while lo + 1 < hi:
        mid = (lo + hi) // 2
        if fits(mid, max(round(mid / aspect_ratio), 1)):
            lo = mid
        else:
            hi = mid
    return (lo, max(round(lo / aspect_ratio), 1))
```

Calling `resized_size(1920, 1080)` returns the size to resize frames to before upload.